**Reference table: data structures for eval hill-climbing**

When a Claude-powered app is improved round by round against a fixed eval, an analyzer reads transcripts and suggests changes. How the cases are divided determines what the resulting score means. The aim is the lightest structure that still yields a trustworthy number.

| | Train / test | No split | Train / validation / test |
|---|---|---|---|
| When | The default | Small set, or a cross-case metric such as pairwise ordering or ranking | Optional, about 150+ cases |
| Scored each round | Train and test | The whole set | Validation, which is scored to pick the winner |
| Analyzer reads | Train transcripts only | A few targeted failure transcripts | Train transcripts |
| Role of test | Picks the winning round and is the headline | None exists | Held back until the end |

**Train / test.** The test slice is measured every round and never opened, which is why it can both select the winner and stand as the reported result.

**No split.** A metric computed across cases fragments inside a slice, so the set stays whole. Reps, meaning repeated runs of each prompt, tighten the noise. Per-round scores are labelled directional in the report. A gain that survives across reps is real signal, but with nothing held out the headline is a number to iterate on and should not be published.

**Three-way.** This suits someone who wants a final number that round selection never influenced. Most evals do not repay the additional bookkeeping.